**Telling an agent how many steps remain**

A loop that informs Claude Sonnet 5.6 of its remaining steps wants each note to matter for one turn only. Cleaning old notes out of the history is the mistake, because the Claude API prompt cache then stops matching. Nothing should be deleted. If betas are not in use, each note goes in a text block following the `tool_result` blocks, and previous notes stay where they were. If the request carries `mid-conversation-system-clear-at-2026-08-21`, the note can be a system message that remains in the transcript and is scoped to its turn by `clear_at: "next_user_message"`.